**`client.skills.versions` (Anthropic TypeScript SDK)**

`client.skills.versions` handles the versions of a skill in the Anthropic TypeScript SDK, and its first argument varies by method. `create` (POST) and `list` (GET) take the skill ID first and use /v1/skills/{skill_id}/versions. `retrieve` (GET) and `delete` (DELETE) take the version first and use /v1/skills/{skill_id}/versions/{version}. Every method accepts a parameters object second.

```ts
client.skills.versions.create(skillID, { ...params })   // -> SkillVersion
client.skills.versions.list(skillID, { ...params })     // -> SkillVersionsPageCursor
client.skills.versions.retrieve(version, { ...params }) // -> SkillVersion
client.skills.versions.delete(version, { ...params })   // -> DeletedSkillVersion
```